Measuring reasoning loss before any fix requires leaving the application's request-building code alone and changing one setting. With `drop_block` on, Claude models with preserved thinking, such as Claude Mythos 5.1, lose the reasoning that follows an edited turn while the request continues. The eval run saves each response's `input_transformations`, the report of dropped blocks, and links it to the score and token usage of its conversation. Within the Claude API's three-arm validation protocol, that run is Arm 2.